Data residency support, including the `inference_geo` setting for where inference runs, is limited to select Claude models, and the list changes with the platform. The first-party Claude API has the longest list, at eighteen models. Claude Models on Google Cloud (Anthropic managed) has seventeen, leaving out only Claude Mythos Preview. Claude Platform on AWS has fourteen, leaving out Claude Mythos 5.2, Mythos 5.1, Mythos 5 and Mythos Preview.